The Linked Identity Terms are the terms for signing in with Claude (beta). While creating an OAuth app in the Claude Console, you select a checkbox that accepts them on behalf of your organization. What comes next varies by client type. A public client clicks **Create** and is finished with the form. A confidential client clicks **Continue**, then **Skip for now**, and sets up client authentication afterward.